`/fork` in Claude Code takes an optional prompt for the background copy it creates. With one, the copy starts working immediately:

```text
/fork open a draft pull request with the work so far
```

Without a prompt, the copy waits for its first instruction. Select its row in agent view (`claude agents`, research preview) and press `Space` to send one, or run `claude attach <id>`. While it waits, the selected row shows `space to send it a prompt`.